A newly hired backend developer, Tunde, has been told to read up before a design review for a system that schedules meetings in bulk. He has the Zoom plugin for Claude open and does not know which of its guides matter for this job.

The plugin's High-Volume Meeting Platform use case names four. The primary one is the rest-api skill (`rest-api/SKILL.md`), which matches the design's command path, where a Command Service calls the Zoom REST API. For events, the use case points to the webhooks skill (`webhooks/SKILL.md`). For auth and the token broker, the component that handles token refresh, it points to the oauth skill (`oauth/SKILL.md`). When Tunde needs more than the summary, the deep implementation reference is the file `distributed-meeting-fallback-architecture.md`. The Zoom plugin is partner-built and lives in Anthropic's knowledge-work-plugins repository on GitHub.